**The Agility CMS plugin for Claude**

Agility CMS is the name of a plugin listed in the Claude marketplace. Its listing describes a range of work inside Agility CMS: finding content, writing it, publishing it and modeling it, along with building pages and wiring up front ends. The plugin carries out this work through the official Agility CMS MCP server, and it uses the permissions of the user's own Agility account.

Six skills come with the plugin, each named for the kind of request it handles:

1. brand-voice
2. build-frontend
3. build-pages
4. content-modeling
5. edit-content
6. get-started

Although get-started comes last in that list, it covers the opening moments of use. It applies in three situations: the user is new to Agility CMS in the current chat, the user asks to get started or set up, or the plugin has just been connected. The skill confirms which account is connected and helps the user pick an instance.

Work on individual content items belongs to edit-content. A content item is an entry such as a blog post, an article, a product, an author or any other list content. The skill finds, creates, updates or translates these items in Agility CMS, and it is the one used when someone wants to draft new content or change content that already exists.